A ticketing company has services in Go, Java and Ruby, and each will call the Anthropic-operated Claude API through the company's Google Cloud project. One developer has started hand-assembling URLs and wonders if a ready-made client exists.

Claude Models on Google Cloud (Anthropic managed) works with the Anthropic SDK for each language, through the client `AnthropicGoogleCloud`. Some languages name it differently:

| Language | Client |
| --- | --- |
| C# | `AnthropicGoogleCloudClient` |
| Go | `googlecloud.NewClient()` |
| Java | `GoogleCloudBackend` |
| PHP | `Anthropic\GoogleCloud\Client` |
| Ruby | `Anthropic::GoogleCloudClient` |

The Go service therefore uses `googlecloud.NewClient()`, the Java service `GoogleCloudBackend`, and the Ruby service `Anthropic::GoogleCloudClient`. In every SDK the name contains `GoogleCloud`, written all lowercase in Go. A client name containing `Vertex` belongs to the other offering, Claude Models on Google Cloud (Google managed).